The Claude apps gateway is built and shipped by Anthropic inside the same `claude` binary that developers already install for Claude Code. Anthropic attributes three behaviors to the gateway and the client being built together. The `/login` flow is gateway-aware, the client applies managed settings automatically at sign-in, and policy is enforced consistently on every request.